Marcus automates staff offboarding for a hotel chain. Two of his workers sometimes try to remove the same departing employee from Zoom at the same moment, and one of them fails with an error about too many concurrent requests.

The Zoom Plugin, a partner-built Claude plugin in Anthropic's knowledge-work-plugins repository, explains this in its rate-limits reference. Zoom enforces lock-key limits, which restrict concurrent operations on user resources. Only one concurrent DELETE is allowed on the same userId, and a POST to `/v2/users` blocks GET, PATCH, PUT and DELETE until it completes. The error looks like this:

```json
{
  "code": 429,
  "message": "Too many concurrent requests. A request to disassociate this user has already been made."
}
```

Marcus should make sure that only one worker deletes a given userId at a time, and let any POST to `/v2/users` finish before sending GET, PATCH, PUT or DELETE requests.